**When the MCP Inspector refuses to touch its secrets file**

A refusal to read or write the secrets file, explained in the log and at the foot of the settings dialogs, is how the MCP Inspector reacts to a key problem; plaintext is not used as a fallback. Four conditions trigger it: the key file does not exist, it cannot be read, it has no content, or the key is configured twice. That last case means setting `MCP_INSPECTOR_SECRET_KEY` together with `MCP_INSPECTOR_SECRET_KEY_FILE`.